To guide AI collaborations over time, students can set down their learning context and goals in a document that they reuse. Care is needed whenever information is shared with an AI, or with any computer system, and students should guard other people's privacy as well as their own. AI Fluency for Students, a Claude Academy course, calls this reusable record a personal learning context document and builds a foundational exercise around it.